**Some of our users still run older MCP clients. If we move our server to the 2026-07-28 revision, do we have to cut them off?**

You don't have to. Model Context Protocol (MCP) revision `2026-07-28` allows one server to serve both groups. Legacy clients, on `2025-11-25` and earlier, expect an `initialize` handshake, while modern clients, on `2026-07-28` and later, send per-request metadata. A server that wants to support both MAY implement both behaviors, which makes it a "dual-era" implementation. This is a permission and not a requirement. If you go modern-only, your server SHOULD name its supported versions in any error it returns to `initialize`, because that message may be the only diagnostic a legacy client can show.